**What does the Valuation Reviewer template in Anthropic's financial-services repo actually do?**

It covers three steps in sequence: it ingests GP packages, runs a valuation template, and stages LP reporting. The GP packages are the valuation packages that GPs provide, and the LP reporting is what comes out the other end. The template is a managed-agent template kept in the GitHub repository anthropics/financial-services, in the directory `managed-agent-cookbooks/valuation-reviewer`. Note that the verb for the last step is "stages": the README states that LP reports still require IR and CCO sign-off outside the agent.